Endpoints for Claude Models on Google Cloud (Google managed) can be global, multi-region or regional. Requests go to one of four Agent Platform host patterns:

```text
aiplatform.googleapis.com
aiplatform.us.rep.googleapis.com
aiplatform.eu.rep.googleapis.com
{region}-aiplatform.googleapis.com
```

Claude Models on Google Cloud (Anthropic managed), the other way to use Claude through a Google Cloud project, has the location `global`.